Device classification, according to the Section 10.6 guidance of Anthropic's clinical-trial-protocol skill, relates to study risk as follows. Class III devices are usually significant risk (SR) and require a premarket approval (PMA). Class II devices may be SR or non-significant risk (NSR). Class I devices are usually exempt unless they are SR. For a device on the 510(k) pathway, the guidance has the protocol leverage the predicate device's safety data and justify a similar safety profile.